`starting_date` marks the inclusive start of a date range on the Claude API's beta Get Skill Usage endpoint, `GET /v1/organizations/analytics/skills`. It is a UTC date in YYYY-MM-DD format, no earlier than 2026-01-01. Sending it enables rollup mode, in which the response holds one row per entity aggregated over the whole range. It takes the place of the single-day `date` parameter, and the two are not sent together. The endpoint requires a Claude Enterprise plan and a key with the `read:analytics` scope.

```http
GET /v1/organizations/analytics/skills?starting_date=2026-02-01
```